**Q: Our test suite fails at random and nobody knows how many tests are flaky. How would I tell Claude Code when to stop looking if I don't know the total?**

Define the stopping point by what new rounds discover rather than by a count. A Claude Code dynamic workflow, which is a script Claude writes to orchestrate subagents, can search in rounds and end when further rounds turn up nothing new. This is the "find issues until the list stops growing" shape:

```text
use a workflow to find flaky tests in this repo: run the suite repeatedly, record which tests fail intermittently, and stop once two rounds in a row find nothing new
```

Here the workflow keeps rerunning the suite and quits after two consecutive rounds add no tests to the list. On Pro, dynamic workflows must be turned on in `/config`.